`order="asc"`, combined with `order_by="updated_at"`, sorts the Admin API's list of Claude Academy enrollments (one member's record in one course each) so that the record whose last change is oldest comes first. A sync job gains a resume point from this: its next run can begin at the final enrollment it read. The Python SDK call, for Claude Enterprise organizations without HIPAA readiness enabled and with a `read:academy` key:

```python
client = anthropic.Anthropic()
enrollments = client.organization.academy.enrollments.list(
    order_by="updated_at", order="asc", limit=1000
)
```